**Which agreement covered Pro and Max use of the Claude Science desktop app**

Someone who ran the standalone Claude Science desktop app on a Claude Pro or Claude Max subscription did so under consumer terms, not the commercial ones that applied to Team and Enterprise users. The agreement for those two plans was Anthropic's Consumer Terms of Service (anthropic.com/legal/consumer-terms). Anthropic has closed that desktop app, and Claude Science now lives inside Claude.